**Q: Linux box. Where do I get SourceKit-LSP for Claude Code's swift-lsp plugin?**

From swift.org. Download Swift at https://www.swift.org/download/ and install it. SourceKit-LSP, the Swift language server that the swift-lsp plugin provides for Claude Code, is included with the Swift toolchain, so installing Swift on Linux brings the server with it. When the install is done, `sourcekit-lsp` should be available in your PATH. The macOS instructions for swift-lsp are different: they call for Xcode from the App Store or `brew install swift`, while the Linux instructions point to the swift.org download.